**What does the Asana plugin for Claude Code actually do? I saw it in Anthropic's plugin repo but haven't tried it.**

The Asana plugin connects Claude Code to Asana's V2 MCP server. With that connection in place, you can create and manage tasks, search projects, update assignments and track progress directly from your terminal. Asana itself is a work management platform for tasks, projects and goals. The plugin lives under `external_plugins/asana` in the `anthropics/claude-plugins-official` GitHub repository. That repository warns you to make sure you trust a plugin before installing, updating or using it, since Anthropic does not control the MCP servers, files or other software that plugins include.